The prior-auth-review-skill in Anthropic's anthropics/healthcare repository defines responses to several errors. If Subskill 2 (Decision & Notification) is invoked without `waypoints/assessment.json`, the user is told to complete Subskill 1 (Intake & Assessment) first. If waypoint files, the JSON outputs saved in `waypoints/`, cannot be written, the error shows the file path, permissions and disk space are checked, and a retry is offered. If required MCP connectors are unavailable, the error lists the missing ones.